**Questions and answers about buying Anthropic shares from third parties**

*I paid a seller for Anthropic shares. Am I now a stockholder?*
Not if Anthropic's Board of Directors did not properly approve the sale. Anthropic's bylaws restrict transfers of its stock, and a purported sale without that approval is invalid. Anthropic would not recognize you as a stockholder, and you would have no stockholder rights.

*The product is a token or a forward contract, not shares. Does that avoid the problem?*
Anthropic's warning covers those forms too. When a third party claims to sell Anthropic shares to the general public, whether as direct sales, "forward contracts," tokenized securities or other mechanisms, it is likely offering something that may be worth nothing because of the transfer restrictions.

*What if the exposure is only indirect?*
Anthropic's advice does not change. If someone offers you any way to participate in an investment in Anthropic, direct or indirect, treat the offer as invalid. You would be investing at your own risk.

*A firm used to be on Anthropic's list of unauthorized firms and has been removed. Is it now approved?*
No. Anthropic keeps a list of firms that are not authorized to buy or sell its shares and revises it periodically as information changes. A removal does not signal that Anthropic recognizes or approves any investment vehicle connected to that firm.

*So how should I treat an offer from an unlisted firm?*
Validate it independently, as you would any purported Anthropic investment. Anthropic does not recognize unapproved transfers, and it does not recognize interests held through special purpose vehicles (SPVs).